**Q: I'm new to this and curious: when Anthropic's productivity plugin first learns my workplace vocabulary, where does it get the words from? My todos are in Linear, if that matters.**

A: It starts from your actual task list. The plugin's `start` skill calls the task list the best source of workplace language and sums up the reasoning as "Real tasks = real shorthand." During the first-run memory bootstrap, the skill has Claude ask where you keep your todos and offers three kinds of answer: a local file (such as TASKS.md or todo.txt), an app (such as Asana, Linear, Jira, Notion or Todoist), or a notes file. Linear is one of the apps named as examples. Claude's prompt also explains the purpose: "I'll use your tasks to learn your workplace shorthand."